**What "Claude Skills for financial applications" teaches**

The Claude Cookbook notebook "Claude Skills for financial applications" (October 15, 2025) applies Claude Skills, specifically the Excel, PowerPoint and PDF skills, to four kinds of finance work:

- It creates financial models in Excel that contain formulas and charts.
- It generates executive presentations from financial data.
- It builds portfolio analysis tools that include risk metrics.
- It automates reporting pipelines that produce several formats.

All of this is written in Python against the Anthropic SDK's beta Messages API.